An IT team that wants to know which hardware and software is deployed, where it is and on which version can ask Claude across every device it manages. The same team can check device health, alerts and inventory for all of its accounts and tenants together instead of clicking through them one by one. Both uses are claimed in the Claude marketplace listing for the LogMeIn Resolve connector.